**Claude Opus on Azure-hosted Microsoft Foundry**

Claude Opus 5.5, Claude Opus 5, and Claude Opus 4.8 are the Opus models with adaptive thinking on Microsoft Foundry (hosted on Azure), available through the Messages API. Adaptive thinking is the mode in which Claude determines for each request whether to think, with no token budget set by the developer. The other three Opus versions, Claude Opus 5.6, Claude Opus 4.7, and Claude Opus 4.6, are not listed for the feature under Azure hosting.